**Q: How do I tell if my MCP server violates SEP-2260?**

Look for three behaviors. Under this Model Context Protocol proposal (created 2026-02-16, Final), changes are required if the server initiates server-to-client requests on standalone HTTP GET streams, sends them independently of client operations, or has background tasks that try to invoke them. The requests covered are `roots/list`, `sampling/createMessage` and `elicitation/create`. The `ping` liveness check is exempt and may be sent at any time on an established session. A server showing any of the three behaviors needs an alternative design. Requests made while handling `tools/call`, `resources/read` or `prompts/get` remain supported. Post-finalization changes appear in the current MCP specification and its changelog.